**One-step `sshHostAllowlist` replacement in Claude Desktop 20.24353.0 or later**

`sshHostAllowlist`, the list of hosts allowed for SSH remote sessions, can have an entry replaced in a single change on Claude Desktop 20.24353.0 or later, when a bootstrap server or the admin console delivers it. An app that is open applies the replacement without restarting. Keep that change separate from any other change that needs a restart. If the two are combined, the app drops the old entry immediately but adds the new one only when it restarts.